**Q: There's a tutorial I can see on academy.claude.com right now, but Claude says it can't find it. Isn't the search live?**

Not quite. The Claude Academy connector's search index refreshes with each site release, so very new content can lag briefly before it shows up in results. Search also covers English content only, which means that translated pages won't appear. You have two ways around a miss. Try a broader keyword, or copy the page's URL, give it to Claude, and ask it to read that page. Since you already have the tutorial open, passing the URL is the direct route.